Anthropic, in its article announcing the Enterprise AI Transformation Guide for Retail, reports a shared pattern among the retail organizations pulling ahead with AI. Each one started with a specific operational problem, proved value within weeks, and expanded from there. The article illustrates the pattern with three companies: Shopify, L'Oréal and Lotte Homeshopping.